"Please keep going" is what a garden pest advisor appends as a user message whenever Claude's web research on an infestation stops partway. The developer wants to replace this nudge with the proper continuation.

On the Claude Messages API, such a stop has `stop_reason: "pause_turn"`. It means the server-side loop running server tools, such as web search, reached its iteration limit, 10 per request by default. A new request lets Claude complete the turn:

1. Keep the earlier messages.
2. Add the response's `content`, unchanged, as an `assistant` message.
3. Send the same `tools` as before.
4. Put no user message after that `assistant` message.

The nudge is dropped, so the request ends on the assistant content. If the response includes a `container`, its ID goes back too. These steps apply without Resumable Messages (beta). A request that enables that beta continues with a resumption token.